**I'm new to Claude Code plugins. I ran `claude plugin validate`, and a part headed "Plugin directory checks for" complained about a missing README, yet the run passed. Is that a bug?**

No, that is the intended behavior. The part of the output that starts `Plugin directory checks for` lists findings from a subset of the checks that Anthropic's directory runs on a submitted plugin, and a missing README is one such finding. Those findings change the verdict line and the exit code only when you pass `--profile directory`, which requires Claude Code v2.1.305 or later.

The command covers only some of the directory's checks, so the directory runs others on a submission as well.